**I keep seeing "leaf version" mentioned around axt-verify. What is it, and should I record it per event?**

A leaf is the entry that an Access Transparency event becomes in your organization's transparency log (beta). Its first byte is the leaf version, which indicates the set of fields that the leaf commits to. A single log may contain leaves of several versions.

Recording the version is unnecessary. A verifier rebuilds the applicable entries for an event and accepts the event when its inclusion proof matches one of them. Your responsibility is to run an `axt-verify` release capable of rebuilding the newest version your log writes. A release that cannot rebuild a version fails every event whose leaf has it.